**We removed someone from our Claude Team plan when he left, and now he's been rehired. Is there a restore option, or does he start from scratch?**

You add him back exactly as you would a new member, and his account history is maintained as long as you use the same email address. On Claude Team and Enterprise plans, an Admin or above does this:

1. Go to Organization settings > Members and click "Add member."
2. Enter the email address he had before.
3. Select the seat type, then set his role and permissions.
4. Click "Add members."

He'll get an email invitation that expires after 21 days. If every seat of the selected type is already assigned, you'll be prompted to purchase one.